A daily Slack report can grow from one day to the next and become harder to scan. The way to prevent that, when scheduling a recurring metrics report with Claude Tag, is to spell out the format in the request. Asking `@Claude` for "a chart with a two-line summary of anything unusual" fixes the output at one chart plus two lines, so the scheduled post remains scannable.